On its v2 MCP client runtime, and when not in compatibility mode, Claude Code can probe a server for MCP protocol revision 2026-07-28. With no configuration, the probe runs for server kinds that support it, but some servers may be skipped. To stop probing, use `legacy`; to probe the supported server kinds explicitly, use `auto`. Both values go in the environment variable `MCP_PROTOCOL_NEGOTIATION`.

```json
{
  "env": {
    "MCP_PROTOCOL_NEGOTIATION": "auto"
  }
}
```